Every message to a smart-home app's text interface must end in a device action, so its developer makes Claude Sonnet 5 call a control tool each time and keeps reasoning off. She is considering Claude Opus 5.6 for multi-room routines and wants to know what changes in her Messages API code.

First, the price: Claude Opus 5.6 has higher input and output prices than Claude Sonnet 5. Second, forcing a tool call is not possible on Claude Opus 5.6. The `tool_choice` type must be `auto` (the default) or `none`, and she asks for the control call in the prompt. Third, thinking can't be disabled. She omits `thinking` or sets its type to `"adaptive"`, and can lower the effort level for less thinking. The default effort is already lower than on Claude Sonnet 5.

More changes appear in the migration checklist for Claude Sonnet 5.